After an upgrade, a translation agency's agents can no longer see a folder that the developer mounts into the server container, and the directory appears empty. The agency runs self-hosted Claude Managed Agents on Docker Compose and came from 0.15.0. The developer had replaced every `cma-onprem` with `cma-server` across her Compose files.

That blanket replacement also changed host paths. A `volumes:` line has two sides: the host path comes before the first colon, and the container path follows it. Upgrades from 0.15.0 or earlier move container paths from `/etc/cma-onprem/` to `/etc/cma-server/` and from `/run/cma-onprem/` to `/run/cma-server/`, so those renames belong to the right of the colon. If the host side is renamed, Docker mounts an empty directory.

The corrected line keeps the existing host folder name, shown here with an example path:

```yaml
volumes:
  - /srv/cma-onprem/files:/etc/cma-server/files
```